**Q: I'd like a sandboxed command to make authenticated requests without being able to read the real secret. Can Anthropic's srt do that?**

Yes, through the `credentials` option of Anthropic Sandbox Runtime (`srt`). It covers environment variables (`credentials.envVars`) and files (`credentials.files`) whose real values the sandboxed command must not read, and each entry has a mode.

With `mode: "deny"`, the value is withheld. With `mode: "mask"`, a sentinel stands in for the value inside the sandbox, and srt's proxy substitutes the real value back on egress to the hosts listed in that entry's `injectHosts`. The default for `injectHosts` is `network.allowedDomains`.

Masking requires `network.tlsTerminate` unless `credentials.allowPlaintextInject` opts out, and files are masked on Linux only.